Students can test their understanding before moving on when a chapter includes differently shaded "Quick Check" boxes. Other elements that improve a LaTeX course chapter include margin notes carrying key insights, call-out boxes, visual hierarchies and a visual table of contents at the start. An instructor gets these by continuing the conversation after the first draft and sending Claude a follow-up prompt to enhance the visual design.